A fleet dispatch tool was prototyped on the Claude API with Claude Sonnet 5.6, adding instructions mid-chat whenever road conditions changed. Production will run on Amazon Bedrock, and the developer assumes the same model carries over.

The prototype relies on mid-conversation system messages, which are `role: "system"` entries appended to `messages`. Amazon Bedrock supports them through the Messages API for fewer models than the Claude API does: Claude Fable 5.1, Claude Fable 5, Claude Mythos 5.1, Claude Mythos 5, Claude Opus 5.5, Claude Opus 5, Claude Opus 4.8, Claude Sonnet 5.5 and Claude Haiku 5.5. Absent from that list are Claude Fable 5.2, Claude Mythos 5.2, Claude Opus 5.6 and Claude Sonnet 5.6.

The developer can pick a listed model such as Claude Sonnet 5.5. Amazon Bedrock (`bedrock-runtime`) has a separate list that includes Claude Sonnet 5.6, through InvokeModel only and not Converse.